Given a choice between polling the Zoom REST API again and again and reacting to events as they arrive, the event-driven design is the recommended one. An answer on this topic should also walk through signature/verification steps and point out the typical pitfalls. That guidance is what the partner-built Zoom plugin's rest-api skill gives Claude for Zoom webhook questions in its forum-derived troubleshooting checklist.